The word "Transport" appears all over a school-bus routing tool, which also has Claude read PDF timetables. Its developer is preparing the `anthropic` Python SDK upgrade from 0.x to 1.x and must separate the library's names from the project's own vocabulary.

The import source decides it. `ProxiesTypes` and `Transport` count as renamed or removed exports in 1.x when they are imported from `anthropic`:

```python
from anthropic import ProxiesTypes, Transport   # on the checklist
from fleet.models import Transport              # the project's own class, stays
```

Two more names are on the same renamed or removed list: `BetaBase64PDFBlockParam` and `READ_MAX_BYTES`. One search covers all four:

```bash
rg -n -F -e "ProxiesTypes" -e "Transport" -e "BetaBase64PDFBlockParam" -e "READ_MAX_BYTES"
```

The developer reads the import behind each match, marks the SDK's names for editing, and leaves the bus-related class untouched.